**Q: Our agents run a lot of code through Claude's code execution. Which admin report tells me what that's costing us?**

The cost report does. With the legacy Usage and Cost API, available to Claude Console organizations, call `/v1/organizations/cost_report`, group by description, and pick out the entries whose description is `Code Execution Usage`:

```bash
curl "https://api.anthropic.com/v1/organizations/cost_report?\
starting_at=2025-03-01T00:00:00Z&\
ending_at=2025-03-15T00:00:00Z&\
group_by[]=description" \
  -H "anthropic-version: 2026-10-21" \
  -H "x-api-key: $ANTHROPIC_ADMIN_KEY"
```

The amounts are USD decimal strings in cents, in daily buckets. The companion usage endpoint, `/v1/organizations/usage_report/messages`, won't help here, because code execution isn't included in it at all.